**Header values in the example Claude Tag channel update**

The values `2026-10-21` and `experimental-claude-tag-2026-10-21` appear in the example request that changes a Slack channel's Claude Tag settings through the Claude API. The plain date is sent in `anthropic-version`, a string header, while the longer value goes in `anthropic-beta`, which is defined as an array of `AnthropicBeta`. Both headers are marked optional for the beta Update Slack Channel endpoint, `POST /v1/organizations/claude_tag/slack_channels/{id}`.

```bash
-H 'anthropic-version: 2026-10-21' \
-H 'anthropic-beta: experimental-claude-tag-2026-10-21'
```